Tomás keeps a helper function that tidies web addresses by lowercasing them, dropping default ports and trimming final slashes. While writing the sign-in callback for his Model Context Protocol (MCP) client, which uses an HTTP transport, he plans to run the returned issuer through it so that near matches pass.

The MCP authorization specification (version 2026-07-28) forbids this. The client decodes the `iss` (issuer) value from the `application/x-www-form-urlencoded` authorization response. After that decoding, it MUST NOT apply any of these before comparing the value to the issuer recorded from validated metadata:

- scheme or host case folding
- default-port elision
- trailing-slash normalization
- percent-encoding normalization

The check is a simple string comparison. If the recorded issuer is `https://auth.example.com`, then `https://auth.example.com/` and `https://AUTH.example.com` are both mismatches, so Tomás leaves his helper out of this code path.